# Worked example: routing part of an application's traffic through EFS

A company on Claude Platform has two services, a coding assistant and a product-description generator, which share one workspace and call different models. It wants to try Enterprise Frontier Safeguards (EFS) on the coding assistant only. EFS is in beta and is Zero Data Retention (ZDR) with Sealed Safety Data written to customer-owned storage.

**First idea: limit EFS to the assistant's model.** This cannot be done. Enabling EFS in the shared workspace would apply it to all requests to all models there, even a model that does not require data retention.

**Working layout: two workspaces.** The company gives the assistant its own workspace and turns EFS on there. The generator's workspace does not change, because EFS is enabled one workspace at a time. Each service reaches the right workspace by API key or workspace ID.

**The assistant's nightly job.** This job uses the Batch API, which EFS supports only partly. Some organizations cannot use it in an EFS workspace. Where it is available, batches are not eligible for ZDR, Anthropic stores their prompts and responses outside the company's bucket for up to 29 days, and the company's team cannot review them because they have no Transcript (the readable copy of a prompt and response). The company changes the job to send each request on its own through the Messages API.

**A rule for every EFS workspace.** Protected health information (PHI) must never be routed to one. EFS is not HIPAA-eligible and falls outside the Business Associate Agreement (BAA).